On Linux and WSL2, a command running under Claude Code's Bash sandboxing can write a file into a hidden folder, see no error, and still lose that file. Hidden folders are locations the sandbox conceals by default, including where command-line tools save their credentials. Because credentials written there may silently disappear, run any login command outside the sandbox.